The Enterprise-Managed Authorization extension for the Model Context Protocol (MCP) centralizes policy in the enterprise identity provider (IdP). The IdP maintains a registry of approved MCP servers, along with the access policies for each one. Administrators configure both the registry and the policies in the identity management tools they already use.